**The environment that `--on-work` gives a script**

`ant beta:worker poll --on-work` runs your spawn script for each claimed work item in self-hosted Claude Managed Agents (beta). It sets four variables for that call:

- `ANTHROPIC_SESSION_ID`
- `ANTHROPIC_WORK_ID`
- `ANTHROPIC_ENVIRONMENT_ID`
- `ANTHROPIC_ENVIRONMENT_KEY`

`ANTHROPIC_BASE_URL` isn't one of them, and the script has it only if you set it on the poller's host. Keep the environment key out of the sandbox, since it gives access to every session in the environment.